Stopping a sandboxed Linux process from creating new Unix domain sockets for local inter-process communication (IPC) is handled at the syscall level. Any `socket()` call that requests the `AF_UNIX` family is intercepted and answered with the `EPERM` error, so no socket is made. This block applies unless such sockets are explicitly allowed, and it serves as an additional security layer. The mechanism is a seccomp BPF (Berkeley Packet Filter) filter, and the tool that applies it is Anthropic Sandbox Runtime, known as srt.